**Tool search (Claude Agent SDK)**

Tool search is a Claude Agent SDK feature that discovers and loads tools on demand. A tool definition is the text that tells the model a tool exists and how to use it, and normally every definition would go into the context window at the start. With tool search active, the agent searches your tool catalog and brings in only the tools it needs. This lets a single agent work with hundreds or even thousands of tools.